The "Worksheet tasks" row in the science teacher plan of Anthropic's `k12-lesson-differentiation` skill is written last. Claude is told to read each tier's final worksheet from top to bottom and name every printed task in order: investigation and CER (Claim / Evidence / Reasoning) tasks with their printed scaffolds, such as "Observation sheet (structured), CER paragraph (frame)", then tier-only add-ons by printed heading, the exit ticket, the "If you finish early" anchor task and the Reflect prompt. Items are listed without restating their text. Nothing unprinted may be named, including "on request" supports, and one tier's cell is never copied from another's.